**Which IDs does the Claude for Government connector wizard need for a registered app?**

Client ID, tenant ID and scope are the three values to collect before connecting Claude to an MCP server through a single-tenant Microsoft Entra app. The client ID is the one needed for any registered app, while the other two are added for the single-tenant Entra case. An administrator uses them when adding a connector in Claude for Government, under **Settings > Config** on the **Connectors** card, with the authentication method called **OAuth (pre-registered app)**.